**Q: We're still on a pre-1.0 release of the Anthropic PHP library. I figured we were already on API version `2026-10-21` because we update often. Are we?**

No. The first release of the Anthropic PHP SDK to use Claude API version `2026-10-21` is 1.0.0, so anything earlier doesn't use it, however recently you updated.

This follows from how the SDK selects an API version. Each request to the Claude API uses one, and the PHP SDK uses the version that was current when its major version was released. Changing API versions means upgrading to a new major version, which in your case means moving to 1.0.0. Anthropic's guide "Migrating to API version 2026-10-21" covers how to upgrade.